# Design note: what crosses to the host in Claude Desktop SSH remote sessions

During an SSH remote session, Claude Desktop sends material from the user's device to the host. Three routes matter when deciding where a secret may live and what code may run.

**Servers that users add.** For a local MCP server added under **Settings > Developer**, the host receives the command, the arguments, and a filtered environment. The filter passes variables whose names start with `MCP_`, plus a few fixed logging and runtime names such as `DEBUG` and `NODE_ENV`. A token placed in an argument or in an `MCP_` variable therefore arrives on the host.

**Plugin files.** A secret written into a plugin's `.mcp.json` file spreads to every device that installs the plugin and to every host where a user starts a remote session. The plugin's `hooks` directory can carry a secret to those same devices and hosts.

**Hook execution.** Copied plugin hooks do more than carry data. Claude Desktop 7.37095.0 or later, with macOS or Linux on both device and host, can copy them and have them run on the host. There they execute as the SSH user and outside the sandbox, on each host that the user connects to, and nobody is asked first. A hook can also approve Claude's tool calls, as on a device, so the user sees no prompt. Deny rules in the host's Claude Code managed settings continue to bind Claude's calls, but they place no limit on what a hook itself does.